**Merge when ready** in the Claude Desktop Code tab turns on GitHub's auto-merge for a pull request, and it has a limit in SSH and WSL sessions. In those sessions you can turn it on for pull requests on github.com that list your account as the author. For any other pull request, turn on auto-merge on GitHub.